**A coworker says some Claude features live under `client.beta` in the TypeScript SDK. What is that, and does it cover every unreleased feature?**

In the Anthropic TypeScript SDK (`@anthropic-ai/sdk`), `beta` is a property of the client that gives access to beta features of the Claude API. Anthropic makes these features available ahead of general release so that developers can test new functionality and give early feedback. The beta counterpart of `client.messages.create()` is `client.beta.messages.create()`.

As for coverage, the `beta` property reaches most beta API features, but not all of them, so don't assume that every beta is found there. To switch on a particular feature, you also add its beta header to the `betas` field when you create the message.